**What's inside a `federated_actor`, and does anything in it come from the caller's own choice?**

A `federated_actor` is the sender type that the Safety Cases API (beta) records for flagged messages on the two cloud platforms, and its fields differ between them.

On Claude Platform on AWS, `provider.signed_principal` holds the ARN of the IAM principal, and AWS signs it. `subject` holds the caller's identifier. When `subject` is a role session's ARN, the session name in it might be one the caller picked, so weigh that name accordingly.

On Claude Models on Google Cloud (Anthropic managed), `subject` is again the caller's identifier, and `provider.project_number` gives the number of the project.

To find the person who wrote the prompt, use your own logs of message IDs.